**Q: Each node in my NetworkX graph only has a one-line description from the first doc that mentioned it. How do I gather everything said about an entity before sending it to Claude?**

Keep a list of mentioning documents on each node and pool their text. In the Claude Cookbook knowledge graph guide, every node has a `source_docs` attribute, and the Python function `summarize_entity(name)` selects each document whose title appears there:

```python
docs_with_entity = G.nodes[name]["source_docs"]
excerpts = "\n\n".join(
    f"[{d['title']}]\n{d['text']}" for d in documents if d["title"] in docs_with_entity
)
```

Every excerpt starts with the title in square brackets, followed by that document's text. Note that the function takes only the entity name as an argument. It reads `G`, the NetworkX graph, and `documents`, the list of fetched documents, from module level, so both must already be built earlier in the notebook.